**Confirmation prompts and invoiced billing**

A confirmation prompt is not part of changing a live Linked billing app (Claude Platform OAuth beta) when the organization has invoiced billing, meaning Anthropic invoices it for API usage and it buys no prepaid credits. Clicking **Save changes** in the Claude Console saves the change at that moment. Uploading a logo does the same, and so does removing one. Check the edit or the image file before acting, since no second step asks you to confirm.